**Q: I came across something called PDF Viewer in the Claude marketplace. Am I right that it can open a PDF from any link I give it?**

No. PDF Viewer, a connector listed in the Claude marketplace on claude.com, renders PDFs only from a limited set of allowed URLs. The listing gives arxiv.org as an example of an allowed address and says that the limit exists for security reasons. A PDF hosted at a URL outside that allowed set is not one that the connector renders. The listing also presents the connector as a demo, calling it a "Demo interactive PDF viewer", and its short summary reads "Demo PDF viewer that renders PDFs from allowed URLs like arxiv.org".